About 7 lines matter in the 900-line log that the sample support desk's `diagnostics` subagent reads, at roughly 31k tokens per call. A log tool able to search, or to return only the ERR and WARN lines, might change that subagent's verdict from `as-tool` (called by the main agent as a tool) to `fold` (moved into the main agent). The 2026-10-08 support-desk example plan in Anthropic's single-agent-loop-kit repository left this unresolved, as a question for owners about what `fetch_device_logs` could do.